`new AnthropicClient { ExtraHeaders = ... }` looks plausible but does not compile against the Anthropic C# SDK. `ExtraHeaders`, the setting that adds HTTP headers to every Claude API request, is set on a `ClientOptions` object, and that object is passed to the `AnthropicClient` constructor. The working file imports `Anthropic.Core` along with `Anthropic`.

```csharp
using System.Collections.Generic;
using Anthropic;
using Anthropic.Core;

// Does not compile: new AnthropicClient { ExtraHeaders = ... }
AnthropicClient client = new(new ClientOptions
{
    ExtraHeaders = new Dictionary<string, string> { ["anthropic-workspace-id"] = "wrkspc_..." },
});
```